**SaaS agreement and an NDA, both under Polish law. Can Lawtern for Claude review them for risks or draft new ones?**

Both jobs fall under the umowy skill of the Lawtern plugin for Claude. Umowy, Polish for "contracts", handles analysis, risk audit, editing and preparation of documents under Polish law. The documents it works on are contracts, annexes, settlements, and terms and regulations ("regulaminy"). SaaS and NDA appear among the types named in its description, next to B2B, IT, IP, body leasing and legal services. You can therefore use it to audit an existing agreement for risks or to prepare a new one. The Lawtern listing states that answers are informational and do not constitute legal advice.